A spreadsheet at a drone-photography booking service has one yes-or-no cell per Claude Console page: "controlled by our AWS permissions?" The engineer filling it in for Claude Platform on AWS finds five pages where a single answer is wrong.

IAM actions govern Console requests that pass through the AWS gateway; other requests reach Anthropic directly and bypass IAM action checks. These pages are split:

| Page | What goes through the gateway |
| --- | --- |
| **Workspaces** | Everything except spend limits |
| **Agents** | Everything except the **Observability** tab |
| **Rate limits** | Only the **Request higher limits** button |
| **Agents overview** | Only the list of agents |
| **Compliance** | Only the **Compliance API** toggle |

So she gives each of them two rows. Viewing rate limits, for example, is marked as bypassing IAM action checks, while clicking **Request higher limits** is marked as governed by IAM and also needs the Admin role.